A developer is writing an architecture overview for a market-research product whose Claude agent compiles competitor reports and pings the app's server when it needs input. He noticed that those pings contain an event type and identifiers and no report text, so his draft describes the integration as keeping no data.

The draft needs correcting. The pings are Claude Managed Agents webhooks (beta, header `managed-agents-2026-04-01`, on the Claude API and Claude Platform on AWS). Managed Agents, webhooks included, is not eligible for zero data retention (ZDR). There is one exception: self-hosted Managed Agents under Legacy ZDR.

The small payload has a different purpose. Sending the `type` and `id` without the full object avoids stale data on retries and keeps deliveries small. The session behind the event is a stateful resource, and its transcript persists until the developer deletes it. His overview should list the feature as not ZDR-eligible unless the exception applies.